**Q: Does math-olympiad always launch every verifier, or can it stop early? I'm thinking about cost.**

It can stop early. The math-olympiad skill, part of a plugin in Anthropic's claude-plugins-official repository, has a rule it calls the "pigeonhole exit": stop launching verifiers once the outcome of the vote is decided. Verifiers are the agents that attack a proposed proof, and their vote is asymmetric, with four needed to confirm and two needed to refute. For example, once two verifiers have dissented, the proof is refuted whatever later verifiers might say, so no more are launched. The skill says that the pigeonhole exit saves about 30% of verification cost on clear cases. That figure is the skill's own claim, and it is stated for clear cases only.